Incognito chats have a limit for users with the unified Claude experience, the version in which chat and Claude Cowork are combined and the message box has no separate Chat and Cowork options. In an incognito chat under that experience, Claude can't create files and can't run code, so a task that depends on either action can't be done there.